Filtering claimed items by kind is unnecessary when emptying a self-hosted Claude Managed Agents work queue after a `session.status_run_started` webhook. A developer might expect to test `work.data.type` so that only sessions get executed, but the loop can forward everything the poller yields. The skipping of non-session work happens inside the SDK's item handler, named `handle_item` in Python, `handleItem` in TypeScript and `HandleItem` in Go.